**Q: I'm new to the Claude apps gateway. Where do I tell it which GovCloud model IDs to use for Amazon Bedrock?**

That goes in the `models` block of `gateway.yaml`. For AWS GovCloud (US), list each model you serve and put its `us-gov.` inference profile in the entry's `upstream_model` field, keyed by the upstream's name. An upstream with no `name` field uses the key `bedrock`:

```yaml
    upstream_model:
      bedrock: us-gov.anthropic.claude-sonnet-5
```

Then set `auto_include_builtin_models: false`, so the gateway exposes only the models you listed. The built-in catalog uses `us.` profiles, which GovCloud replaces with `us-gov.` ones. Afterward, check that your list includes Claude Code's default model and its Haiku model for background tasks, because omitting either one calls for an added policy.